Chatting with an AI has a limit: the scientist steers each step, so the time savings stop when the scientist leaves. Delegating an entire workflow gets past that limit, and it calls for a way to judge whether to trust what comes back. Two things come out of learning this, a weekly reporting agent for the scientist's field and a tested skill that handles part of the work their way. Claude Academy's AI Fluency for Scientists (beta) covers it in "Learn to work agentically".